**Design note: running scheduled agents with nobody watching**

This note covers operating Claude Managed Agents scheduled deployments (beta, `managed-agents-2026-04-01`), which start sessions from a cron schedule without a person or client present.

**Spending limits live on the deployment and land on the session.** We set `budget` in the session format, `{type: "limit", max_list_cost: {amount, currency}}`. Amounts are strings of cents (`"500"` means $5) and the currency must be `USD`. When a run fires, its session receives a copy of the cap and is thereafter an ordinary budgeted session.

**Budget edits are safe to make and undo.** The update rules for a deployment differ from a session's. We can supply `budget` at creation or in a later update, remove it by updating with `budget: null`, and restore it afterward. Any edit reaches only sessions fired after it. To alter the cap on a session already in progress, we update that session directly.

**Approvals need an owner.** Because no client is connected at fire time, a tool call that pauses for approval would leave the run waiting indefinitely. Calls pause under `always_ask`, the default for MCP, and under `auto` when there is no determination. We therefore run a `session.status_idled` webhook handler that answers them.

**Async tools need a second path.** Our new deployments set `async_tools` to `{"type": "enabled"}`. With async tools, the idle webhook might not be sent for a call waiting on approval. A companion process lists the events of `running` sessions and picks up such calls.

**Capacity.** The organization-wide limit is 1000 scheduled deployments. If our count approaches it, we ask Anthropic support for more.